**Worked example: matching two project ideas to a macOS Video SDK scenario**

Suppose a developer has two macOS projects in mind and wants to see which patterns in the Zoom plugin describe them. The Zoom plugin is a partner-built Claude plugin in the anthropics/knowledge-work-plugins GitHub repository, and its Video SDK reference for macOS lists five high-level scenarios: a pro desktop collaboration client, a broadcast control workstation, a support command center, creative studio review rooms, and internal operations and runbooks.

**Project A.** A host needs one screen for moderating a session and deciding its layout, and an operator may later need to issue commands while the session runs.

The broadcast control workstation matches point for point. It is described as a host dashboard for session moderation and layout control. The operator requirement corresponds to its command channels for runtime operator commands. Those channels are optional in this scenario, so a version of Project A without them still fits the description.

**Project B.** A production team working from several locations wants to look at video together. The people presenting, the people producing and the people giving feedback should each have controls suited to their part.

Creative studio review rooms is the match. That scenario offers high-quality desktop video previews together with remote collaboration, and its controls are role-based, covering speakers, producers and reviewers.

**The deciding question.** Both projects involve control over a session, so the developer asks whom the controls are described for. The broadcast control workstation names a host and an operator. The review rooms name three roles: speaker, producer and reviewer.